**New `modelPricing` and `pricing.overrides` keys in Claude Code 2.1.334**

`modelPricing` in Claude Code gained three keys in version 2.1.334 (December 1, 2026): `cacheWrite5m`, `cacheWrite1h` and, for Haiku 5.5, `longPrompt`. The gateway's `pricing.overrides` gained three keys of its own in the same release. The old keys kept working.

```
modelPricing:        cacheWrite5m, cacheWrite1h, longPrompt (Haiku 5.5)
pricing.overrides:   cache_write_5m, cache_write_1h, long_prompt
```